**Q: Our app asks for tool approval on both desktop and phone. The user taps allow on the phone. Does the desktop client, running the Managed Agents TypeScript reference loop, keep waiting on its own prompt?**

No. The reference custom tool loop treats the first processed `user.tool_confirmation` event for a call as the decision, regardless of sender. The phone client counts, and so would an earlier run of the desktop process. An allow ends the prompt that is still open.

The same rule has a security cost in Claude Managed Agents. A script with an API key, a Claude API access token or a self-hosted worker's cloud credentials could approve its own call, so keep those away from scripts. Failing that, record the user's answer before sending it, and run an `ask` call only if the record allows it.